**Which JupiterOne tool matches which lookup**

To retrieve active alerts from JupiterOne through Claude, the tool is `get-active-alerts`. Exploring entity types is the job of `list-entity-types`. Running a J1QL query, meaning a query against the asset inventory that JupiterOne holds as a graph, goes through `execute-j1ql-query`. All three belong to the JupiterOne connector, which is listed in the Claude marketplace.